Aiko's team wrote its endpoint conventions once, as reusable guidance that Claude Code follows while writing code. She wants pull request reviews to enforce the same conventions without her maintaining a second copy.

That guidance is a skill, stored in a `SKILL.md` file, and Claude Code's Code Review can include it. In the root `REVIEW.md`, the file of review-only instructions, Aiko adds `@` and the path on a line of its own:

```markdown
# Review instructions

@.claude/skills/api-review/SKILL.md

Treat any change under `migrations/` as Important.
```

The path takes the form `.claude/skills/<folder>/SKILL.md`, written from the repository root, with the skill's folder directly under `skills/`. Code Review includes a skill file only when it reads `REVIEW.md` from a protected branch, so Aiko protects that branch too. The review receives only the body of `SKILL.md`.